Priya maintains a customer-support agent built on the Claude Agent SDK and has written a class that saves conversation transcripts to her team's database. She checks it by hand: run a query, look at the rows, resume, and hope nothing was lost. She wants a real test instead.

The TypeScript and Python Agent SDKs each include a conformance suite for this job. Her class is a `SessionStore` adapter, an object that mirrors session transcripts to an external backend through the required methods `append` and `load`. The suite asserts the behavioral contract those two methods must meet, along with the contract for the optional methods. Priya implemented only `append` and `load`, which is fine: tests for an optional method she left out, such as `delete` or `listSubkeys`, are skipped automatically. TypeScript exposes the suite as `runSessionStoreConformance` (Agent SDK v0.3.345 or later), and Python as `run_session_store_conformance`.